**Repeated `input_required` results in MCP SEP-2322**

An `input_required` result, which tells a Model Context Protocol client that the server needs more input, can be sent more than once for the same logical request under SEP-2322 (Multi Round-Trip Requests, created 2026-02-03). If the user's answer triggers another requirement, the server responds to the retried tool call with a new one. In the Azure DevOps example, the Resolution "Duplicate" makes a "Duplicate Of" work item ID necessary. Every attempt gets a new JSON-RPC id: 1, 2 and 3 in that example. The SEP is Final and doesn't reflect later protocol changes.